**Directory Tour: `capabilities/content_moderation/`**

The `capabilities/content_moderation/` folder of Anthropic's claude-cookbooks GitHub repository holds the cookbook "Content policy enforcement with Claude," which converts a written content policy into program-enforceable rules. A reader can approach its files in the following order.

1. **`guide.ipynb`** is the place to start, and because it is fully executed, nothing needs to be run to see its outputs. It covers the schema, rule language, engine, compiler, LLM assertions, extraction, adding rules from plain English, domain swap and evaluation.
2. **`engine.py` and `pipeline.py`** contain the rule engine and the two Claude stages. The guide imports them and shows the interesting parts.
3. **`data/ad_creatives/`** is the worked example, with a schema, a policy document, a hand-written reference ruleset, labeled samples and synthetic creative images that `build_creatives.py` regenerates.
4. **`data/product_listings/`** is the second domain, marketplace listings, which deals with counterfeits, medical claims, off-platform payment and seller-tier rules.
5. **`data/ugc/`** is the third domain, comments and reviews, which deals with harassment, PII and spam.
6. **`evaluation/run_eval.py`** runs the whole pipeline against the labeled samples in all three domains.

Every company and brand in the sample data is made up, and the creative images are generated with Pillow. On that basis the cookbook says the ground-truth labels are correct by construction and that nothing resembles a real advertiser.

The cookbook reports 21 correct decisions out of 22 labeled samples. The single miss is a borderline comment in which a new account links its own blog, and the notebook explains why it happens and how sharpening one field description in the schema fixes it.